HEX color codes give Claude a way to handle color-heavy charts more accurately. The Claude Cookbook recipe on charts, graphs and slide decks, dated March 3, 2024 and coded against `claude-sonnet-5-5`, reported that Claude occasionally struggles when a chart depends on many colors to convey information, with grouped bar charts containing many groups as its example. Asking Claude to first identify the colors in the graph using HEX codes can boost accuracy. The recipe presents this as a possible improvement, without promising a correct reading every time.